**Which identity providers can't use the usual callback with `cma-server-admin login`, and what do they use? We run self-hosted Claude Managed Agents and may switch providers.**

Two cases depart from the standard `http://127.0.0.1/callback`. In each, the administrator registers a different redirect URI on the login application, and developers add a matching flag to the `login` command.

| Provider | Redirect URI to register | Flag to add |
| --- | --- | --- |
| Microsoft Entra ID | `http://localhost/callback` | `-listen localhost:0` |
| A provider that requires the port in the URI | A fixed-port URI, such as `http://127.0.0.1:8123/callback` | `-listen 127.0.0.1:8123` |

Entra ID uses the name `localhost` in both the URI and the flag. In the fixed-port case, 8123 is an example, and the flag carries the same port as the registered URI.